**Will I pay for reasoning the new model can't use?**

No charge applies to it. Take a conversation begun on Claude Opus 5.6, continued on Claude Opus 5, and then returned. During the Claude Opus 5 turns, the API drops the thinking blocks that Claude Opus 5.6 produced and bills nothing for them. On return, Claude Opus 5.6 reads its own blocks once more. The practice to follow in any such model switch is to send the complete history every time.